**Can I turn off memory support on a self-hosted worker?**

*Some of my Managed Agents workers never need memory. How do I switch it off, and is there a catch?*

Give the `EnvironmentWorker` sync interval option its disabling value:

* Python: `memory_sync_interval=None`
* TypeScript: `memorySyncIntervalMs: null`
* Go: `MemorySyncInterval` set to `-1`

Do this only for workers whose sessions attach no memory stores. In Claude Managed Agents (beta), a worker with memory disabled doesn't download stores and doesn't sync them. If such a worker picks up a session that has stores attached, the session runs without them, while its system prompt goes on describing those stores to the agent.